Kenji maintains an invoicing bot in which Claude asks his code to create a bill with dozens of line items. On long invoices the request from Claude stops partway through, and he has started writing a routine that guesses the missing closing brackets.

The cut-off piece is an incomplete tool use block, the part of a Claude Messages API response in which Claude asks for a tool to be run with certain input. When the block is incomplete because the response hit the `max_tokens` limit, the cap on how many tokens the reply may contain, the fix is to retry the request with a higher `max_tokens` value. Kenji can drop the bracket-repair routine and resend the same request with a larger limit.

That guidance appears in the evaluation log of the Claude Cookbook guide "Retrieval augmented generation" of July 2, 2024, which drew on the Claude documentation of that time.